Customer connections and sign-in connections share an ID format but link different things in Claude Platform OAuth (beta). Each is a record of a link to your app, and each has an ID beginning with `ocon_`. A customer's connection ties the customer's Claude organization, which is its organization account with Anthropic, to one of your user profiles, the record in your own organization that stands for that customer. A sign-in connection ties one person's Claude account to your app.